A hospital pharmacist is asked to review only the dosing parts of a draft study plan, while the principal investigator looks at the aims and the patient group. Neither wants to read the other's material. The Clinical Trial Protocol skill in the anthropics/healthcare repository writes these parts to separate files. Step 2, Foundation, produces protocol sections 1-6, covering summary, objectives, design and population, in `02_protocol_foundation.md`. Step 3, Intervention, produces sections 7-8, covering administration and dose modifications, in `03_protocol_intervention.md`. The investigator takes the first file and the pharmacist takes the second. The split comes from the skill's modular design, which keeps protocol development in Claude Code within output limits. Both files belong to a preliminary protocol that, according to the skill's README, requires professional consultation.